**Does it matter what happened to the account that originally generated a thinking block we're replaying?**

It can. If another account produced the block and that account is no longer in good standing, the Claude API may leave the block out. Your request still succeeds, and the model replies without that reasoning. This applies to requests sent to Claude Fable and Claude Mythos models, Claude Opus 5, Claude Opus 5.5, Claude Opus 5.6, Claude Sonnet 5.5, Claude Sonnet 5.6 and Claude Haiku 5.5. The cause is the block's origin rather than a change to earlier messages, so cleaning up history edits in your harness, such as keeping the conversation append-only, won't prevent it.